**Q: Would a quick paragraph on the CEO satisfy the management part of Anthropic's initiating-coverage research document?**

It would not. The Management Team section of the Task 1 (Company Research) document, in the initiating-coverage skill of Anthropic's financial-services repository, contains a 300-400 word bio for each of 3-4 key executives. Every bio must include the executive's current role, prior experience, key accomplishments and education, with enough detail to assess track record and capabilities.

Bios are only part of it. The same section also covers board composition and governance, insider ownership, and an assessment of management's track record.